Completion of Step 4 is the point at which the clinical-trial-protocol skill (anthropics/healthcare GitHub repository) says it will update the intervention's metadata file. For that reason the Protocol Foundation subskill, Step 2, names two newly created outputs, the foundation markdown and the protocol metadata JSON, and separately flags one file as not yet updated. The flagged file is `waypoints/intervention_metadata.json`.